**I described a complicated form-filling job in a single paragraph of my Agent Skill, with validation mentioned in the middle. I'm worried Claude will jump past it. How should I write it?**

Rewrite the operation as a workflow of clear, sequential steps. Explicit steps prevent Claude from skipping critical validation, so give the check a step of its own. In a PDF form filling Skill, the sequence can be to analyze the form, create the field mapping, validate the mapping, fill the form, and verify the output. The validation step then reads:

```markdown
**Step 3: Validate mapping**

Run: `python scripts/validate_fields.py fields.json`

Fix any validation errors before continuing.
```

In this example, `validate_fields.py` is the Skill's own script and `fields.json` holds the field mapping.